**A TypeError while attaching a team's workspace**

Amara, a platform administrator, is onboarding a new team and wants its workspace connected to the company's monitoring endpoint. Her script passes two IDs positionally, and Python rejects the call with a `TypeError`.

The endpoint is a telemetry destination. The Anthropic Python SDK manages its workspaces with `client.organization.telemetry_destinations.workspaces`. The signatures `add(workspace_id, *, destination_id)` and `remove(workspace_id, *, destination_id)` contain a bare `*`, so `destination_id` must be a keyword argument.

```python
# client is the Anthropic Python SDK client
ws = client.organization.telemetry_destinations.workspaces
ws.add(workspace_id, destination_id=destination_id)
page = ws.list(destination_id)
ws.remove(workspace_id, destination_id=destination_id)
```

`add` sends POST /v1/organizations/telemetry_destinations/{destination_id}/workspaces/{workspace_id} and returns `TelemetryDestinationWorkspace`. `remove` sends DELETE to that path and returns `DeletedTelemetryDestinationWorkspace`. `list(destination_id, **params)` takes the destination ID first, sends GET /v1/organizations/telemetry_destinations/{destination_id}/workspaces, and returns the paginated `SyncPageCursor[TelemetryDestinationWorkspace]`.